A test in Marek's payments repository passes four times out of five. He inherited the code from a contractor, and Claude Code's first fix looked plausible but missed the case that actually causes the failure.

This is a job for higher effort, the Claude Code setting that controls how long Claude thinks. In the session, Marek runs one of these:

```
/effort high
/effort xhigh
```

Raising effort makes sense when a correct result hinges on cases that are quick to overlook. A flaky test qualifies, and so does a bug in code someone else wrote, or a schema change where Claude has to locate every reader of the old shape. At these levels Claude examines more edge cases and verifies more of its own work before it answers. Marek pays for that checking in additional time and tokens.